Every question sent to a board-game rules helper starts with the same long rulebook, and its developer wants to understand what storing and reusing that opening text costs. Claude API pricing has three rates for the prompt cache, which holds a prompt prefix (the opening part of a prompt).

"5m cache writes" is the charge for writing the prefix to the 5-minute prompt cache. "1h cache writes" is the charge for writing it to the 1-hour prompt cache. "Cache hits and refreshes" is the charge for reading the prefix from the cache, and that read also refreshes it.

On Claude Sonnet 4.6, storing the rulebook costs $3.75 / MTok (per million tokens) in the 5-minute cache or $6 / MTok in the 1-hour cache. Reading it back costs $0.30 / MTok. These rates differ by model.